# What claude.ai asks for after `claude mcp add --web`

In Claude Code, `claude mcp add --web <name> <url>` adds a remote MCP (Model Context Protocol) server to a claude.ai account as a connector. The command only begins the job, and the rest happens on claude.ai. On Pro, Max, and Ultra plans (Claude Code v2.1.330 or later, with a claude.ai login), the command prints one of three instructions, determined by the address. Team and Enterprise plans use a different set of cases.

**Click Connect.** This appears when the address matches a verified listing in the Anthropic Directory, the catalog of reviewed connectors at claude.ai/directory. The resulting connector is named after the listing, and the name typed on the command line isn't used for it.

**Add the connector, then connect it.** Here Claude Code found no verified listing for the address, so claude.ai opens a form. Read the name and address on the form before submitting, and add the server only if you trust it.

**Finish connecting.** The account already holds a connector at that address. Sign in on the page that opens, or connect it from claude.ai/customize/connectors. Sometimes the page has no Connect option while the command is still waiting; pressing Enter in the terminal then checks whether the server works without any sign-in.

While you work in the browser, a waiting command checks claude.ai and ends without further input as soon as the connector is connected. Enter makes it check at once. Its patience runs out after 10 minutes. A longer setup is completed on claude.ai, after which you run the same command a second time.